`DISABLE_AUTOUPDATER` is the environment variable that turns Claude Code's auto-updates off entirely. Set it in `env`, the settings key that holds environment variables for Claude Code. It does a different job from the `autoUpdatesChannel` setting, which only chooses whether updates follow the `"stable"` or the `"latest"` release channel.